The `mcp-tunnel` Secret is where setup stores the certificate authority (CA) and server certificate of a Claude Enterprise MCP tunnel on Kubernetes. Secrets that you create hold the rest: `tunnel-connect` has the connect token, `tunnel-setup` the setup token, `tunnel-ca` your own CA, and `tunnel-tls` your own server certificate. A name changes when you replace a connect token or your own CA, so list the real names before deleting:

```bash
kubectl -n mcp-tunnel get secrets
```